Mei manages developer laptops, and her team runs a mix of Claude Code versions. Everyone has two settings on: one that has Claude's actions reviewed automatically, and one that cuts down approval prompts. She wants to know whether the second lets commands bypass the first.

The first is auto mode, a permission mode in which a classifier reviews Claude's actions. The second is auto-allow, a Bash sandboxing mode in which Claude Code approves most sandboxed Bash commands for you. How they combine depends on the version:

- In Claude Code v2.1.345 and later, auto-allow doesn't approve commands in auto mode.
- On earlier versions, commands that auto-allow approves can skip auto mode's classifier.

To rule out that skip, Mei needs each laptop on Claude Code v2.1.345 or later.